Consignment sheets reach an auction house as PDFs. Nine times out of ten Claude only has to read the text, though now and then a blank form needs completing. The developer wants the everyday recipe close at hand and the rest out of the way.

Anthropic's `pdf-processing` Agent Skill shows the high-level guide pattern. Its `SKILL.md`, the main instruction file, keeps a short Python snippet using pdfplumber inline and links to everything else:

````markdown
## Quick start

Extract text with pdfplumber:
```python
import pdfplumber
with pdfplumber.open("file.pdf") as pdf:
    text = pdf.pages[0].extract_text()
```

## Advanced features

**Form filling**: See [FORMS.md](FORMS.md) for complete guide
**API reference**: See [REFERENCE.md](REFERENCE.md) for all methods
**Examples**: See [EXAMPLES.md](EXAMPLES.md) for common patterns
````

Reading a consignment sheet needs only the quick start. Claude loads `FORMS.md`, `REFERENCE.md` or `EXAMPLES.md` only when needed, so the form guide stays unread until a form turns up.